**Egress check script and metadata addresses**

The egress check script for self-hosted Claude Code runners behind the Agent Proxy (public beta) tests example cloud metadata addresses. Its result has a limit: when a cloud control is what blocks the metadata server, an address can still answer. To verify the block in that case, request credentials the way your cloud's documentation describes and check that no credentials or token come back.